A clinical documentation specialist compares two rich-text documents pulled from a test server. An ordinary progress note reads well, but a form with tables inside tables has lost its layout. The difference comes from a stated limitation of mcp-server-fhir, the experimental FHIR connector in the anthropics/healthcare repository. When its `get_document_content` tool decodes RTF (Rich Text Format), it uses a minimal decoder and not a full parser.

The decoder is a group-aware strip with handling for cp1252, `\uN` and `\bin`. The README calls this "fine for EHR note bodies", which is why the progress note came through well. Exotic RTF, such as nested tables and fields, degrades to plain text, so the flattened form is the expected result.